**Q: What counts as an "unanticipated problem" in a trial protocol drafted with Anthropic's clinical-trial-protocol skill?**

The clinical-trial-protocol skill, in Anthropic's GitHub repository anthropics/healthcare, defines the term in protocol Section 8.4 and attributes the definition to OHRP/FDA. An unanticipated problem involving risks to participants or others is any incident, experience or outcome that meets ALL three of these criteria:

1. It is unexpected, meaning its nature, severity or frequency is not described in the protocol, consent form, investigator brochure or device labeling.
2. It is related or possibly related to participation in the research.
3. It suggests that the research places participants or others at greater risk of harm than was previously known or recognized.

An event that meets only one or two of the criteria falls outside the definition.